**Development Partner Program enrollment is organization-wide**

The Development Partner Program, Anthropic's optional program for sharing Claude Code sessions to improve its services and train models, is a setting that covers a whole organization. Once the organization enrolls, the setting applies to all of its members. Every member of the organization is also informed that the organization has enrolled in the program.